**The "Prompt engineering techniques" module**

"Prompt engineering techniques" is the third module of the Claude Academy course "Building with the Claude API." It begins with a lesson titled Prompt engineering and then teaches four techniques, one per lesson: Being clear and direct, Being specific, Structure with XML tags, and Providing examples. A quiz on prompt engineering techniques ends the module before the course turns to tool use with Claude.